**Runner exits on every restart after enabling Anthropic-managed git**

A Claude Code self-hosted runner that quits at startup each time the orchestrator brings it back may have a capacity conflict. The symptom appears after the Anthropic git proxy is enabled, through `CLAUDE_RUNNER_USE_GIT_PROXY=1` or `--use-anthropic-git-proxy`, on a runner whose capacity was not lowered to `1`. Switching to `--capacity 1` fixes it, and extra replicas restore parallelism. The conflicting value, `--capacity 4`, comes from Anthropic's Kubernetes and Docker Compose deployment recipes for self-hosted environments (public beta for Team and Enterprise plans).